Jonas, a wedding photographer, set Claude to sort his downloads folder every night. In the morning the folder was untouched, and his laptop had been asleep since dinner.

His folder choice explains it. In Claude Cowork, a scheduled task is work that Claude repeats on a schedule, and picking a folder for one turns on **Require this computer**. With that setting on, the task runs only while the computer is awake and Claude Desktop is open. A sleeping laptop or a closed app means no run.

To get his sorting done, Jonas schedules the task for a time when he is editing, with the laptop awake and Claude Desktop running.

A different symptom has a different fix. If Claude Desktop doesn't offer the **Require this computer** option at all, the person should ask an admin to turn on **Computer access**.